**Letting sandboxed tests reach a local database on a Mac**

Daniel runs a database on his MacBook, and his integration tests connect to it through a port on localhost. He keeps the Claude Code sandbox on, which restricts what Claude's commands can reach over the network. So far he has run those tests himself in another window and pasted the results back to Claude.

Claude Code 2.1.352 (December 17, 2026) added the `sandbox.network.allowLocalPorts` setting, which lets sandboxed commands connect to specific localhost ports. Daniel can allow the port his database listens on and have Claude run the tests with the sandbox still enabled. Because the setting works on specific ports, he names only the ones the tests need. The release added it for macOS.